**Alternatives to agent view for parallel work**

Agent view (research preview) in Claude Code manages local background sessions that you dispatch yourself, and several other features also run Claude in parallel. Agent teams coordinate multiple sessions that message each other. Claude Code in the cloud runs sessions in a managed cloud environment instead of locally. Projects has Claude coordinate parallel cloud sessions from one conversation and tell you which need you. Cross-session messaging is a related feature that lets the sessions you run pass findings to each other.